**Weird one: our Claude Fable 5.2 agents were fine in week one, and now they request sign-off constantly. We haven't edited the system prompt. What drifted?**

Look at what the agents carry between sessions. Memory, notes and instruction files can accumulate cautious instructions over time, and when Claude Fable 5.2 follows them closely it asks for approvals it doesn't need. In early testing, Anthropic saw this mostly when several agents worked together.

The remedy is to remove outdated instructions from the agent's context. Make those edits for new conversations only, since changing `system`, `tools` or an earlier message in a resumed conversation can fail the prefix check and return a 400 error. Keep your own confirmation step for risky or irreversible actions.